Securing the link between the Claude apps gateway and its RDS PostgreSQL store takes two settings in the example Terraform module for AWS ECS Fargate in anthropics/claude-code. On the database side, TLS is enforced by `rds.force_ssl=1`. On the gateway side, the trust anchor is the RDS CA bundle built into the container image, and the connection string checks against that bundle using `sslmode=verify-full`.